Which chats are exposed when a project in claude.ai's new projects experience is removed? There are two categories. One is chats belonging to a classic project, the chat-bundling kind, that was upgraded. The other is chats that were opened from a Cowork session. Where such a chat lives is no guide, since it may be in any project or outside all of them. Claude Enterprise organizations also get no list of these chats in the reply from the Compliance API's Delete project endpoint.